To tell the `ant` CLI which project and workspace to use for Claude Models on Google Cloud (Anthropic managed), choose between passing values on the command line and setting them in the environment:

| Value | Flag | Environment variable |
|---|---|---|
| Project ID | `--google-cloud-project` | `ANTHROPIC_GOOGLE_CLOUD_PROJECT` |
| Workspace ID | `--google-cloud-workspace-id` | `ANTHROPIC_GOOGLE_CLOUD_WORKSPACE_ID` |

Authentication itself comes from Google Application Default Credentials. An API key, an authentication token, a configuration profile, or Anthropic's federation variables can take precedence over these settings, so leave them unset.